Adults learning piano send messages such as "I think my left hand is just hopeless" to a practice app's assistant. Running on Claude Opus 4.8, it answers straight away with a diagnosis and a drill. The advice is useful, but the app is marketed as a patient companion, and the replies feel brisk.

That briskness is the model's baseline. Claude Opus 4.8 tends toward a direct, opinionated style, uses emoji sparingly, and has minimal validation-forward phrasing, meaning wording that leads by affirming the user. A product with a warmer or more conversational voice should ask for it in the prompt:

```text
Use a warm, collaborative tone. Acknowledge the user's framing before answering.
```

The first sentence sets the overall tone. The second tells Claude Opus 4.8 to recognize what the learner said about the left hand before it moves on to the exercise.